Exemptions from Claude Code's read block, `blockReadsOutsideWorkingDirectories`, work only when passed through the `--settings` flag, the Agent SDK's `settings` option, or the SDK's `applyFlagSettings()` method, a scope called Host only. They are also ineffective with the `--restricted` flag and, from v2.1.323 onward, in background sessions. Each entry in the array must be an absolute path to a local file or folder, and a symlink needs two entries, one for the link and one for its target. The key is `permissions.blockReadsExemptPaths`, which requires v2.1.315 or later and is unset unless you supply it.